**Q: What does `compaction_limit_reached_error` mean? I assumed it was a failed summarization call in my Managed Agents session.**

It doesn't report a failed request. Compaction is the summarization of context that can occur during a session, and the beta Managed Agents API marks it with an `agent.thread_context_compacted` event. A `session.error` event of type `compaction_limit_reached_error` means the turn stopped because the context was compacted the maximum number of times in a row without the model producing a message or a tool call.

The error object carries `message` and `retry_status`. Normally the thread goes idle with `stop_reason: retries_exhausted` (a child thread then terminates), and the next `user.message` begins a new turn. With `async_tools` enabled it can stay `running` first, and a tool call waiting on the client can leave it idle with `requires_action`.